**So a new teammate installed Claude Code, we're both on Bedrock, and hers opened in fullscreen right away. Meanwhile I updated mine and got a prompt offering fullscreen. What changed?**

Both behaviors trace back to Claude Code 2.1.239. Claude Code has a fullscreen renderer and a one-time offer to use it, and some setups had been excluded from that offer. Version 2.1.239 added the offer on Bedrock, Vertex, Foundry and the other previously excluded setups, which explains your prompt. The same release made new installs on those setups start in fullscreen, which explains why your teammate's fresh install opened that way.